A head of operations risk is asked to review a set of AI agents before her firm adopts any of them. Her first two questions are how many there are and which parts of each are able to write.

Anthropic's anthropics/financial-services repository offers ten Claude Managed Agent templates: `pitch-agent`, `market-researcher`, `earnings-reviewer`, `meeting-prep-agent`, `model-builder`, `gl-reconciler`, `kyc-screener`, `valuation-reviewer`, `month-end-closer` and `statement-auditor`.

All ten share one shape. Each has three leaf workers, the subagents that the main agent delegates to, and only one of the three has the `Write` tool. In `pitch-agent`, for example, the workers are researcher, modeler and deck-writer, and only deck-writer holds `Write`. In `model-builder` they are data-puller, builder and auditor, and the one with `Write` is builder. She has one writing worker to look at per template.